Every week, a university's IT administrator receives messages from staff asking for more room to spend on Claude. She reads each one by hand, and she usually learns that someone is near their ceiling only when they write in.

Claude Enterprise gives admins three abilities that bear on this, according to Anthropic's August 2026 guide to cost visibility and control in Claude. Admins can automate the review of spend limit increase requests. They can identify members who are close to their spend limit. They can also find members whose usage is changing rapidly.

These sit alongside Claude Enterprise's hard spend caps, which place ceilings on usage for the organization, for individual users, or for a group, and which bind right away.